Weather alerts for vineyard owners come from an agent that calls a forecast service. The developer wants to decide whether the service's key may be placed in request headers, in request payloads, or in both, and had planned a wrapper script to police it.

Claude Managed Agents (beta, header `managed-agents-2026-04-01`) handles this on the vault credential. An `environment_variable` credential sits in the sandbox as an opaque placeholder that is swapped for the real secret when a request leaves. Its optional `injection_location` object, placed beside `networking`, holds two booleans: `header` covers request headers and `body` covers the request body.

```json
{
  "type": "environment_variable",
  "secret_name": "FORECAST_API_KEY",
  "secret_value": "your-secret-here",
  "networking": {"type": "limited", "allowed_hosts": ["api.example.com"]},
  "injection_location": {"header": true, "body": false}
}
```

This object is the credential's `auth` value. Environment variable credentials don't yet work with self-hosted sandboxes.